The Usage and Cost API and the Claude Code Analytics API were both released on the Claude Platform in 2025 for programmatic monitoring, with different scopes. The Usage and Cost API, released August 18, allowed administrators to monitor their organization's usage and cost data. The Claude Code Analytics API, launched September 10, gave organizations daily aggregated usage metrics for Claude Code, including productivity metrics, tool usage statistics and cost data.